**`.putHeader("X-Api-Key", apiKey)` stands in for `apiKey` in Java**

`.putHeader("X-Api-Key", apiKey)` puts the Claude API key into `X-Api-Key` on an Anthropic Java client. It is called on `AnthropicOkHttpClient.builder()` in place of the `apiKey` method, which under API version `2026-10-21` sends the key as `Authorization: Bearer`. The swap suits a proxy or gateway that reads `X-Api-Key`.

```java
AnthropicClient client = AnthropicOkHttpClient.builder()
    .putHeader("X-Api-Key", apiKey)
    .build();
```